`--transform id --raw-output` is a flag combination for list endpoints in the `ant` CLI, Claude Platform's command-line tool. `--transform id` selects the ID of each result and `--raw-output` leaves off the quotes, so the output is one bare ID on each line. The CLI is built to compose with standard shell tooling, and tools such as `head` and `xargs` work on this output directly:

```bash
ant beta:agents list --transform id --raw-output | head -1
```